**`configs.bash.permission_policy`**

`permission_policy` on the `bash` tool is the permission policy for tool execution, read through the `anthropic_beta_bedrock_agent` data source. That data source is how the Anthropic Terraform provider represents a Managed Agents agent on Amazon Bedrock. The policy sits under `tools.agent_toolset_20260401.configs` and has three read-only nested attributes, none of which has any fields listed in the provider's documentation:

```
tools.agent_toolset_20260401.configs.bash.permission_policy.always_allow
tools.agent_toolset_20260401.configs.bash.permission_policy.always_ask
tools.agent_toolset_20260401.configs.bash.permission_policy.auto
```